Rule R7 of the science reference in Anthropic's `k12-lesson-differentiation` skill lists six kinds of real above-level extension, and an extension needs at least one of them. They are engineering application, a counter-phenomenon or anomalous case, quantification (grades 3+), a forward PE preview (PE stands for Performance Expectation), scientific argumentation, and a societal/ethical dimension (grades 6–12). Two of the six carry a grade restriction.